By scanning Claude's answers for phrases like "I looked up" and "I opened", a sneaker-resale app tries to tally its online activity. The pattern matching misses cases and cannot tell paid actions from free ones.

The Claude API response already reports this under `usage.server_tool_use`, which counts calls to server-side tools. One use of the web search tool shows up in this part of `usage`:

```json
"server_tool_use": {
  "web_search_requests": 1
}
```

One use of the web fetch tool appears like this:

```json
"server_tool_use": {
  "web_fetch_requests": 1
}
```

The two counters are priced differently. Web search requests are charged in addition to tokens, at $10 USD per 1,000 searches on the Claude API. Web fetch requests add no charge beyond standard token costs. The app can drop its phrase matching and read these two fields.